For one tool to receive JSON of any shape from Claude on Amazon Bedrock, its input schema has to allow additional properties. The flexible tool extraction technique achieves this by giving `"json"` the type `"object"` and setting `"additionalProperties"` to `True` (the Python value) in the tool spec's input schema. The tool defined this way is called `to_json` in the Claude Academy course "Claude with Amazon Bedrock," and the prompt then states which fields to pass to it.